Midway through a client review, Helen is told that one holding has a data problem. She wants to know which numbers it affects and whether anything was quietly fixed or removed behind the scenes.

In Anthropic's Claude for Financial Advisors plugin, the `holdings-sanity` subagent checks holdings before drift analysis. It returns a flag table whose `Contaminates` column names the downstream figure that each problem feeds, along with an explicit list of the checks that passed. It never repairs data, drops a position or estimates a missing field, so nothing it raises has been settled already.

The verdict decides what comes next. `BLOCKING` means a flag would corrupt the drift table itself, so Claude resolves it with the advisor first. `FLAGS` means the review continues, with the caveats carried into the output. Helen reads the `Contaminates` column to see which figures are in question.